For a week, the developer of a wedding seating planner has fought with one feature. The app asks Claude, through the Claude API, for table assignments as JSON in a fixed shape. The developer removed unsupported schema features, kept `strict: true` on only the critical tools, flattened the nested guest objects and split the work across requests. The schema is valid, and the trouble keeps coming back.

At this point, more rewriting isn't the recommended move. For persistent issues with a valid schema in structured outputs (the feature that makes Claude's JSON or strict tool input follow a JSON schema), contact Claude support at https://support.claude.com/en/articles/9015913-how-to-get-support. Include the schema definition itself in the message. For the seating planner, that means sending the full JSON schema for tables and guests, not just a description of the symptom.